**"LOW CONFIDENCE WARNING" in the Prior Authorization Review skill**

The "LOW CONFIDENCE WARNING" is a message in the Intake & Assessment subskill of the Prior Authorization Review skill (anthropics/healthcare). Claude is told to show it when overall confidence in the clinical data extracted from the documentation is below 60%. After the warning, Claude lists the low-confidence areas and offers three options:

1. Continue, which may result in a pend or denial.
2. Request additional documentation.
3. Abort.